`BetaManagedAgentsAgentCustomToolUseEvent` is the C# SDK event through which a Claude Managed Agents session (beta) asks the client to run a custom tool, identified by `call.ID`. A client must never start the same call twice. The answer goes back as a `BetaManagedAgentsUserCustomToolResultEventParams` whose `CustomToolUseID` is that ID, and this send can fail. When it does, the session history shows the call as though it were still waiting, although the tool has already run. Reconnect logic that trusts the history alone could therefore execute it again.